# Questions engineers ask when planning a self-hosted worker

In Claude Managed Agents, a self-hosted sandbox (beta) keeps tool execution in your infrastructure. An environment worker is the process you run to claim sessions from a `self_hosted` environment's queue and carry out their tool calls.

**Must I pick a provider that has a Claude guide?**
No. Any sandboxing platform can host a worker that you build. A provider guide supplies instructions specific to that product.

**Who has published one?**
Vercel, Cloudflare, Fly.io, Modal, E2B, and Daytona have, along with Blaxel, Namespace, Superserve, AWS Lambda MicroVMs, and GKE Agent Sandbox.

**Does the worker have to run all the time?**
It can, as an always-on worker, but that is one of two patterns. Workers can also be triggered from webhooks.

**How do I give every session its own sandbox?**
Launch sandboxes with the SDK poller, with a spawn script, or on Kubernetes with the Helm chart.

**Can the agent call tools I wrote?**
Yes. The worker can serve your custom tools. Tools from an MCP server inside your network qualify too, once you wrap that server as custom tools.

**How does work reach the worker?**
You create a session that targets the environment, and Anthropic enqueues it as a work item. With the Python SDK, where `client` is your API client, `agent_id` is your agent's ID, and `environment_id` identifies the self-hosted environment:

```python
session = client.beta.sessions.create(
    agent=agent_id,
    environment_id=environment_id,
)
```

The session waits in the queue until a worker claims it.